**Reading and updating a single engagement in Zoom Contact Center**

Among the 8 operations in the Engagements tag of the Zoom Contact Center API, no DELETE method appears. A developer holding an engagement's ID can fetch the engagement or change it, in both cases at `/contact_center/engagements/{engagementId}`. The change is made with PATCH, and the Zoom plugin's rest-api reference in anthropics/knowledge-work-plugins gives its operation ID as `updateEngagement`. The fetch is a GET named `getEngagement`.